**`idp_connection_ids`**

`idp_connection_ids` is an array of strings in each `verified_domains` entry of the Compliance API's effective organization settings response (GET `/v1/compliance/organizations/{organization_id}/settings`). It names the identity provider (IdP) connections that the domain routes single sign-on to, in the order they were added to the domain. An empty array means the domain routes to none. Every ID corresponds to an `id` in the `identity_providers` setting, and a listed connection is usable only while its single sign-on is enabled.